**How to Get Practitioners Claude-Certified**

These steps describe how a services firm can move its staff toward one of Anthropic's role-based Claude certifications.

1. **Join the Claude Partner Network.** The certifications are offered to members of this network. A firm that is not yet a member can apply to it.

2. **Pick a credential for each person.** Members have four to choose from:
   - Claude Certified Associate: Foundations
   - Claude Certified Developer: Foundations
   - Claude Certified Architect: Foundations
   - Claude Certified Architect: Professional

3. **Prepare with the courses.** Certification preparation courses are found in the Anthropic Partner Academy.

4. **Sit the exam.** Pearson Professional Assessments delivers the Claude certification exams. Candidates should expect a proctored exam, which is one taken under supervision, and should expect their identity to be verified.

5. **Collect the badge.** Each person who passes gets a digital badge. Anthropic describes the purpose as allowing a services firm to show that its practitioners can design and deliver Claude solutions for clients.

The organizations involved have separate jobs in this sequence. The Claude Partner Network determines who can earn the certifications, the Anthropic Partner Academy holds the study material, and Pearson Professional Assessments handles exam delivery.